**Were extensions already blocked before this change?**

Staff at a translation agency tell Mateo, their help desk lead, that the add-ons in their Claude app stopped working on Tuesday. He wants to know whether the block was switched on that day or had been in place earlier.

The Compliance API activity feed (`GET /v1/compliance/activities`) records this in a `ClaudeOrganizationSettingsUpdated` activity. In its `updates` array, the entry of type `claude_desktop_extensions_blocked` (`ClaudeDesktopExtensionsBlocked`) tracks the Claude Desktop option "Block all desktop extensions", which blocks every desktop extension, even those on the organization's desktop extension allowlist.

Mateo reads `previous_value`, the state immediately before the change. True means the option was chosen. False or null means it was not, so a null should be handled like false.

```json
{
  "type": "claude_desktop_extensions_blocked",
  "current_value": true,
  "previous_value": null
}
```

This entry shows that extensions were unblocked until this change.